Tomasz connects Claude to a supplier's product catalog for a bicycle shop. Every query to the supplier's API returns long records full of fields the shop never uses. He asked the supplier for a slimmer response and was turned down, and he cannot edit their service himself.

This is a case that Programmatic Tool Calling (PTC) on the Claude API is suited to: third-party APIs and tools that a developer may not be able to modify directly. With PTC, Claude writes code that is invoked in the Code Execution environment. That code calls the tool and can drop the irrelevant parts before they reach the model's context window, which reduces how much context the catalog uses while the supplier's API stays unchanged. The Claude Cookbook tutorial of November 24, 2025 demonstrates PTC in Python with `claude-sonnet-4-6` against a mock team expense API.